**Layout of the `commercial-legal/` directory**

`commercial-legal/` is the directory of the Commercial Counsel plugin in Anthropic's claude-for-legal repository. It contains the entries below, with the contents of `skills/` omitted.

```
commercial-legal/
├── .claude-plugin/plugin.json
├── .mcp.json
├── CLAUDE.md
├── README.md
├── agents/
│   ├── renewal-watcher.md
│   ├── deal-debrief.md
│   └── playbook-monitor.md
├── skills/
└── hooks/hooks.json
```

`CLAUDE.md` is the team practice profile, which is written by cold-start and edited by the user. The `agents/` folder holds three agent files.